Active Work and Pending Tasks are two headings in the summary format that the Claude Cookbook's Python recipe "Session memory compaction" gives Claude for compressing a long conversation. Active Work describes what was in progress when the session ended: the specific task, direct quotes that show exactly where work left off, and any partial results or intermediate state. Pending Tasks covers the remaining items the user requested that have not been started, and it separates "explicitly requested" items from "implied/assumed" ones.